**Decision guide: which check does your Managed Agents workflow need?**

The Claude Managed Agents cookbooks in anthropics/claude-cookbooks show several ways of checking an agent that runs on Anthropic's hosted runtime. Choose by what is being checked and when.

**If a person should take part in a decision,** use `CMA_gate_human_in_the_loop.ipynb`. It implements expense approval through the custom tools `decide()` and `escalate()`, and teaches the custom-tool round trip, the `requires_action` idle bounce, and parallel-tool-call dedupe.

**If a draft should be revised until it meets a standard,** use `CMA_verify_with_outcome_grader.ipynb`, which builds a grade-and-revise loop with Outcomes. A writer produces a cited research brief. A stateless grader fetches every URL and checks every quote against a rubric, and its feedback drives revisions until the brief passes. You learn `user.define_outcome`, the `span.outcome_evaluation_*` events, and how to write a rubric that the grader can act on.

**If the thing that changed is the prompt,** use `CMA_prompt_versioning_and_rollback.ipynb`. Versioning happens server-side: v1 is created and evaluated against a labelled test set, v2 ships, a regression is detected, and sessions are pinned to version 1 to roll back. The notebook covers `agents.update`, version pinning on `sessions.create`, and where the review gate moves when prompts are not code.

**If the sessions have already finished,** use `CMA_agent_security_review.ipynb`. Describe what each agent is allowed to do, convert Managed Agents sessions, Messages API logs or Agent SDK logs into transcripts, and flag anything that looks off with rules in code. Claude then reviews every session in a dynamic workflow, with your code checking its custom tool calls, and you act on a ranked report that quotes its evidence. Parts 1 and 2 run offline.